Blank white rectangles where a product photo and headline belong are a sign that a template was filled with incomplete data. Either a field had no value or the `asset_id` it pointed to did not exist, and the empty placeholders were rendered silently inside an otherwise professional-looking design. This is how Canva autofill behaves as described in the gotchas file for canva-creator, a skill in the small-business plugin from Anthropic's knowledge-work-plugins repository.